**Q: What's the sequence when Claude runs `/cold-start-interview` in legal-builder-hub?**

The skill, from the legal-builder-hub plugin in Anthropic's anthropics/claude-for-legal repository, gives Claude an ordered workflow. After checking for existing configuration, Claude runs Part 0, which is the role and integration check. It then asks what the skill calls the five questions, covering practice type, industry, team and tooling comfort. With those answers, Claude matches the profile against skills in the registries and recommends a starter pack of community legal skills. For each recommended skill, Claude shows a summary of its SKILL.md file. The user chooses from the recommendations, and Claude installs the skills that were picked.